**Q: Which private key formats does Claude Code's self-hosted Agent Proxy accept for OAuth, and can I hand it the PEM file directly?**

The PEM needs encoding first. For OAuth 2.0 client credentials or JWT bearer, the secret value stored on the proxy's side is the unencrypted key's PEM text, base64-encoded with no line breaks:

```bash
# Linux
base64 -w0 <key-file>

# macOS
base64 -i <key-file>
```

Both credential types take an RSA key of 2048 to 4096 bits in PKCS #1 or PKCS #8 form. Client credentials also accept an EC key on P-256, P-384, or P-521 in SEC 1 or PKCS #8 form. For JWT bearer, use RSA. The secrets file entry's `allowed_hosts` must list the token URL's host and every host the credential is used for.